The claude-md-improver skill in Anthropic's claude-md-management plugin pairs its advice on what to add to a CLAUDE.md file with a list headed "What NOT to Add." Its update guidelines put four items there: obvious code information, generic best practices, one-off fixes and verbose explanations. Every item is shown with a sample marked "Bad," and the verbose-explanation item also gets a "Good" rewrite for comparison.